**Can I export a full year of spend to a spreadsheet?**

*I want a CSV of the last twelve months of Claude Enterprise spend, broken out per person. I figured the export would cover any range I pick.*

You do choose the period, but the spend report goes back at most 90 days, so it won't reach across twelve months. The spend report is a CSV of your spend data that you export from the analytics dashboard in your Claude Enterprise account.

Each row represents one member's use of one model, and it shows the product, requests, tokens, and spend. For a yearly figure, the Analytics dashboard itself displays total spend and spend by model for the month, quarter, or year.